`claude-opus-5-6` as executor, the model doing the task, can consult nine advisor models through the Claude API's beta advisor tool. Claude Opus 5.6 is built for long-running agentic coding and knowledge work. Its accepted advisors are `claude-mythos-5-2`, `claude-fable-5-2`, `claude-mythos-5-1`, `claude-fable-5-1`, `claude-mythos-5`, `claude-fable-5`, `claude-opus-5-6`, `claude-opus-5-5` and `claude-opus-5`. The advisor ID goes in the `model` field of the `advisor_20260301` tool definition. Sonnet, Haiku and Opus 4.x models are absent from the list, so pairing one with Opus 5.6 returns `400 invalid_request_error`.